On-hand resources give a Claude Managed Agents job existing material to work with, and there are two kinds. A `github_repository` resource takes a URL plus optional `mount_path` and `checkout`, with its token supplied at session setup. A file resource begins with an upload through the Files API and is then attached in this shape:

```
{type: "file", file_id, mount_path}
```

Files seeded this way are read-only.